**Q: Our handler assumes that a tool-use-limit or compaction-limit error in Managed Agents on Bedrock is always followed right away by `retries_exhausted`. Safe?**

Not quite. In the beta Claude Managed Agents API on Amazon Bedrock, the usual sequence after either `session.error` (`BetaManagedAgentsToolUseLimitReachedErrorObject` or `BetaManagedAgentsCompactionLimitReachedErrorObject`) is that the thread goes idle with `stop_reason: retries_exhausted`. A child thread then terminates, and the next `user.message` starts a new turn.

Your handler needs to cover two other paths. When the session has `async_tools` enabled, the thread can remain `running` for a while first. The thread can also go idle with `requires_action`, and not terminate, when a tool call is still waiting on the client.